Passengers at a train station kiosk won't wait long, so the fare assistant runs Claude Opus 4.8 at `low` effort, the level meant for latency-sensitive work. Most questions go well. Trips that combine a transfer, a discount card, and a peak-hour rule sometimes get a hasty answer.

Raising effort, the parameter that trades capability for speed and cost, to `high` or `xhigh` is the usual remedy for shallow reasoning on Claude Opus 4.8. When latency forces effort to stay at `low`, targeted guidance in the prompt is the alternative. The developer can add this text for the multi-rule fare questions:

```text
This task involves multistep reasoning. Think carefully through the problem before responding.
```

The guidance tells the model that the task has several steps, which counters the under-thinking that moderately complex tasks risk at `low`.